**Q: I've seen MCP Inspector load-test summaries with `stages` and `intervals` in them, but mine has neither. Am I missing something? And how would I tell if a run got cut short?**

Nothing is missing. Those blocks appear only when the mode that fills them is on. `steps` comes with a scenario, `stages` with a stepped run, `intervals` with `--load-interval` and `warmup` with `--load-warmup`. The `openLoop`, `connections`, `churn`, `fanout` and `workers` blocks follow the same rule. A default run's summary contains none of them, so scripts should treat them as optional.

For a run that was cut short, look for `stoppedEarly`. It appears when the run ended before its bounds and carries a `reason` and a `detail`.